Onboarding at a translation agency means a spreadsheet and forty minutes of clicking: invite the engineer to the Anthropic organization, set a role, add them to the right project areas, and later check what was spent. The agency's lead developer wants code to do it.

The Admin API is built for managing the organization programmatically. It covers members and roles, invites, workspaces and workspace members, API keys, service accounts, workload identity federation (WIF), customer-managed encryption keys (CMEK), rate limit reports, and usage and cost reports. It lives under `https://api.anthropic.com/v1/organizations/*`, and in the `ant` CLI under `ant beta:organization`.

Two neighboring jobs fall outside it. The Admin API does not send messages, so the translation requests themselves go to the Messages API, where an Admin API key doesn't work. Profiles for the agency's end customers belong to the separate User Profiles API.